Side-by-side reading is the intended way to use two resources on computer use with Claude. One is a written guide to computer-use best practices, located at claude.com/blog/best-practices-for-computer-and-browser-use-with-claude. The other is a macOS reference implementation that describes the guide as its companion: the computer-use-best-practices quickstart, titled "Computer and Browser Use with Claude", in Anthropic's GitHub repository anthropics/claude-quickstarts.